**A net figure without a report endpoint**

With no profit and loss report to call, a quarterly estimate from Zoho Books has to be computed. Claude is told to sum `total` across `list_expenses` from January 1 to quarter end and subtract it from the invoice sum that `list_invoices` returns with `response_option=3` over those dates. The output must call the result an invoiced-and-recorded estimate rather than a P&L, leaving the accountant to confirm basis. For the Step 0 country check and year-to-date dates, the values `fiscal_year_start_month`, `country_code` and `currency_code` come from `get_organization`. The method belongs to tax-season-organizer in Anthropic's Small Business plugin.